The canvas-design skill, which Anthropic publishes in the anthropics/skills repository for making posters and other static art, applies one standard to every type of content. Claude is told that the approach should still be sophisticated even if the user requests something for a movie, a game or a book. The skill says never to lose sight of the idea that the piece "should be art, not something that's cartoony or amateur."